**Does Claude Code make a cloud environment for me, or do I have to create one?**

*I'm about to try my first Claude Code cloud session and never set up any environment. Will it just fail?*

Usually it won't. Claude Code's cloud session features create a default cloud environment automatically when you don't have one yet, so a first-time user normally has nothing to configure. The environment holds settings such as the network access level, environment variables and setup script for cloud sessions.

There is one exception. If your organization has turned off personal environments, you need to choose an organization-shared environment or a self-hosted environment instead. In a self-hosted environment, the repository clone and everything after it run on your organization's own runners.